The lowest starting price in the current Claude lineup, from $0.10 input and $0.50 output per million tokens, belongs to Claude Haiku 5.5 (adaptive thinking, default effort `medium`, June 2026 knowledge cutoff). At $4 / $20 is Claude Opus 5.6, with always-on adaptive thinking, `medium` default effort, and an October 2026 cutoff. The highest price, $8 / $40, is Claude Fable 5.2, which has always-on adaptive thinking, `high` default effort, and a June 2026 cutoff. These three and Claude Sonnet 5.6 all offer 1M tokens of context and 128K max output.